**Why one stuck command can freeze a bash tool session**

An application that implements Claude's bash tool keeps one shell process alive and can detect the end of each command's output by watching for a unique marker line, called a sentinel. Consider a command that sits waiting for input. It never finishes, so the marker that should follow it is never printed, and the application keeps reading with no end. The session is blocked permanently. The protection is a command timeout: a deadline applied to every command, with no exceptions.